**Q: My host app passes `managedSettings` through the TypeScript Agent SDK. I assumed these always apply, but on company laptops they seem to do nothing. Why?**

They don't always apply. `managedSettings` lets your host process supply policy-tier settings to the session it spawns, but a machine with admin-deployed managed settings takes a different path. There, Claude Code ignores your values unless the admin's highest-priority managed source sets `parentSettingsBehavior: 'merge'`. It also never merges them while a `policyHelper` supplies managed settings.

Even when merging is allowed, your values pass through a restrictive-only filter, so not everything you send is admitted. Check with the admin whether their highest-priority source sets `parentSettingsBehavior: 'merge'` and whether a `policyHelper` is in use. One exception exists: a host that sets `CLAUDE_CODE_PROVIDER_MANAGED_BY_HOST` has three specific keys read straight from the payload, subject to version requirements.